`ssh.exe` is the program that opens SSH connections when Claude Desktop on Windows connects over OpenSSH, which became the default in third-party (3P) deployments with v4.16336.0 (2026-11-03). It replaced `Claude.exe` in that role. Firewall or endpoint rules that allow SSH by program need to allow `ssh.exe` as well. If `ssh.exe` starts but can't reach the network, the connection fails, and the built-in library does not step in.